Specialized Access is a tier of Anthropic's Cyber Verification Program (CVP) that covers authorized pen testing and red teaming of critical infrastructure, along with research into the highest-severity techniques. It is meant for teams whose work requires authorized, high-risk offensive testing of critical systems, such as flight operating systems, power grids, and interbank transfer infrastructure. Applications come from organizations only, on Enterprise or API, and up to 25 users can be approved.